# Worked example: tracing `model` and `reply_mode` for a Slack workspace

Suppose you manage Claude Tag with the Anthropic Terraform provider, which is in public beta, and want to see which settings level supplies a workspace's `model` and `reply_mode`. The `anthropic_beta_claude_tag_slack_workspaces` data source reports this through the read-only blocks `items.sources.model` and `items.sources.reply_mode`.

```hcl
data "anthropic_beta_claude_tag_slack_workspaces" "one" {
  slack_workspace_id = "T0123ABCD"
  include_inherited  = true
}

output "model_source" {
  value = data.anthropic_beta_claude_tag_slack_workspaces.one.items[0].sources.model
}

output "reply_mode_source" {
  value = data.anthropic_beta_claude_tag_slack_workspaces.one.items[0].sources.reply_mode
}
```

With `include_inherited` set to `true`, `settings` holds what applies once the organization's Slack defaults are taken into account, and every member of `sources` names the level a value comes from.

Each output has six nested attributes to look through: `default`, `slack_channel`, `slack_default`, `slack_grid_channel`, `slack_parent_channel` and `slack_workspace`.

Expect no identifier under `default` or `slack_default`, since neither nested schema lists any attributes. The other four levels do carry identifiers.

Under `slack_channel`, read `slack_channel_id` for the channel's identifier, which starts with `slch_`. Under `slack_parent_channel`, read the attribute of the same name, which gives the parent channel's identifier and also starts with `slch_`.

Under `slack_grid_channel`, go one step deeper into the nested `slack` object, which contains Slack's own identifiers for the channel under that other workspace. Its `channel_id` begins with `C` or `G`, as in `C0456EFGH`. Its `workspace_id` names the workspace the channel is in and begins with `T`, as in `T0123ABCD`.